Session transcripts from the Claude Agent SDK sit on a container's local disk by default, so restarting the container, scaling down, or moving to another node loses them. A production service that needs its transcripts to last from one host to another uses a `SessionStore` adapter for that purpose. One caution applies to containers shared by several tenants: keep every tenant's stored data apart, for example by assigning a distinct key prefix per tenant inside the `SessionStore` adapter.